Priya writes data pipelines at a logistics firm that reaches Claude through Amazon Bedrock. A colleague in another office mentioned picking the Haiku 5.5 model for their sessions, but when Priya opened the model list in her terminal it wasn't there.

The version of Claude Code, Anthropic's terminal coding tool, is the first thing to check. Release 2.1.339 added Haiku 5.5 to the `/model` picker on three providers: Bedrock, Vertex and Foundry. On a build from before that release, the picker on those providers didn't include it.

Once Priya is running 2.1.339, she opens the picker inside a session and selects Haiku 5.5 from the list:

```
/model
```

Her colleagues who connect through Vertex or Foundry got the same entry in the same release.